An organization move in Linked billing (Claude Platform OAuth, beta) includes a billing gap. The gap opens when the customer is unlinked from their first Claude organization, and it closes when your app exchanges the code from an approval for the other organization. Requests that bill the customer are refused during that whole interval. For that reason, begin the move only once someone who holds the Admin or Billing role in the other organization is ready to approve.